One mistake, asking for a scope that your app isn't allowed to use, shows up in two forms in the beta for signing in with Claude. Calls to the token endpoint or to the endpoint for pushed authorization requests (PAR) get `invalid_scope`, while a standard authorization request produces an error page and never redirects. You can stop requesting the scope, or you can enable it where scopes are switched on: the app's **Permissions** tab.